**Analyst here. If I hand Claude Cowork a one-off data question, do I only get a number back? I need to see how it got there.**

You get more than a number. Answering an ad-hoc data question is an example task for Claude Cowork, and it returns three things: the query, the chart, and the plain-English answer.

Because the query comes back alongside the answer, you can read it as part of your review. The chart and the plain-English answer cover the person who asked and doesn't want to read a query. The workflow is the usual one in Cowork: brief Claude on the question, step away, and check the results when you return.